You created an MCP tunnel (Claude Platform research preview), yet it is not offered when you set up a Claude Managed Agents session. There are two possible causes. Tunnels are workspace-scoped, so the Claude Console may have a different workspace selected than the one holding the tunnel. Otherwise, the tunnel has no active CA certificate, and you need to register one on its detail page. With both resolved, it is listed at the top of the **Select a server** dropdown menu in the Create session dialog box.